# Timeline: the life of the agent in the Chat SDK × Claude Managed Agents quickstart

The quickstart `managed-agents/chat-sdk` in anthropics/claude-quickstarts puts one Managed Agents agent behind a browser chat.

**Creation.** `npm run setup` prints the IDs that go into `.env`. Leaving the `agent_...` placeholder there produces `400 Invalid agent ID`; re-paste the printed value. A generic `404 not found` on every request, beginning with the first, is a different problem: the org lacks Managed Agents access, and the SDK sends the `managed-agents-2026-04-01` beta header on each call. Use an org that has access.

**Revision.** After editing `setup/agent-config.ts`, run `npm run update-agent`. It calls `agents.update` to push the new name, model and system prompt onto the existing agent as a new version. Running sessions stay on their pinned version, while new chats get the latest. Running `npm run setup` again would create a duplicate agent.

**A bad edit.** An `always_ask` tool or a custom tool in the agent config leads to "The agent asked for an approval this bridge doesn't handle". The chat bridge offers no approval surface, so the session is parked awaiting confirmation. Use `always_allow` or build the `user.tool_confirmation` round-trip, then open a new chat, since the stuck one does not recover.

**Retirement.** This command archives the agent and the environment:

```bash
node --env-file-if-exists=.env --input-type=module -e 'const client = new (await import("@anthropic-ai/sdk")).default();
await client.beta.agents.archive(process.env.CLAUDE_AGENT_ID);
await client.beta.environments.archive(process.env.CLAUDE_ENVIRONMENT_ID);'
```

Archiving is permanent, and archiving the agent also removes its sessions from the sidebar.